**Three Delaware entity types compared**

The entity-compliance skill in Anthropic's corporate-legal plugin (repository anthropics/claude-for-legal) calls it a common and consequential error to treat a "Delaware entity" as a single bucket. Corporations, LLCs and LPs formed there have different filings, different deadlines and different consequences for a miss. The table shows the split as the skill states it, with its own verification notes.

| Type | Annual report | Tax | Due | Basis cited |
|---|---|---|---|---|
| Corporation (Inc., Corp.) | Required | Franchise tax | March 1, both | 8 Del. C. §§ 501–502 [verify current] |
| LLC | Not required | Flat $300 | June 1 | 6 Del. C. § 18-1107(d) [verify current fee and date] |
| LP | Not required | Flat $300 | June 1 | 6 Del. C. § 17-1109 [verify current] |

For a corporation, the annual report captures director and officer information, and the franchise tax is calculated by the authorized-shares method or the assumed-par-value capital method, whichever is lower. The LP rule runs parallel to the LLC rule.

Because the calendar turns on entity type as well as jurisdiction, Claude is instructed to confirm the type from the entity table before computing or reporting a deadline, and never to copy a deadline between types in the same state.

The skill names two ways that giving an LLC the March 1 date does harm. Spurious "overdue" flags can mask the actual June 1 exposure, or a user can take the corporation rule as universal and miss the June 1 LLC deadline. When the table lists a Delaware entity with no type, Claude is to flag it as `type_unknown` and ask the user to confirm before computing either deadline.